The sample size calculator in Anthropic's clinical-trial-protocol skill, `scripts/sample_size_calculator.py` in the anthropics/healthcare repository, may not support time-to-event endpoints, as the skill itself notes. Time-to-event endpoints are those such as survival or time to progression. When the primary endpoint is of this type, Step 4 tells Claude to use a pattern-based approach drawn from similar trials and to add a disclaimer.